# How to change the way Claude Code responds

Claude Code has two places for standing instructions. CLAUDE.md carries what Claude should know about the project and is always loaded. An output style sets how Claude responds: its role, tone, and response format. These steps put each request in the right place.

1. **Ask whether the instruction is about the project or the reply.** Coding conventions, build commands, and project structure stay true whichever style is active, so they go in CLAUDE.md. Length, format, the amount of explanation, or a different role such as a writing assistant concern the response itself and go in an output style.

2. **Ask whether you might want it off again.** Only one output style is active at a time, and you can switch whenever you want. A preference for explanations alongside code while learning a codebase is a good candidate, because it can be dropped later without touching CLAUDE.md.

3. **Look at the built-in styles first.** Claude Code ships with built-in output styles, among them Concise for shorter responses.

4. **Write a custom style if none fits.** You can author your own, for example one that answers every question with a diagram first.

5. **Use both together.** An active style does not replace CLAUDE.md. The two combine, so the project's build commands still apply under any style.

6. **Move guarantees into a hook.** Claude treats CLAUDE.md and output styles alike as instructions to follow, which means neither one is enforced. A hook is an action that Claude Code runs on reaching a lifecycle event, and it is the right tool for anything that has to happen every time.